**What a multi-statement request can contain in the Snowflake SQL API v2**

A multi-statement request, enabled with the session parameter `MULTI_STATEMENT_COUNT`, may mix DDL, DML and SELECT. A temp table created in statement 1 is visible in statement 2. The snowflake-api skill reference in Anthropic's claude-tag-plugins repository also lists operations that are supported only inside such a request: `BEGIN` / `COMMIT` / `ROLLBACK`, `USE`, `ALTER SESSION`, session-variable assignment, and the creation of temporary tables or stages.